**Q: Our MCP webhook traffic slowed way down this afternoon, but nothing shows errors. Is upstream quiet, or did we break our endpoint?**

It could be neither, so look at your latest refresh response. In the MCP Events extension (SEP-3415, 2026-10-05), the optional `deliveryStatus` object on an `events/subscribe` refresh can report rate-limiting:

```json
"deliveryStatus": {
  "active": true,
  "lastDeliveryAt": "2026-02-19T16:28:00Z",
  "lastError": null,
  "throttled": true,
  "retryAfterMs": 60000
}
```

The optional boolean `throttled: true` means that the server is currently limiting outbound deliveries for this subscription. Deliveries are delayed and are not failing, so the client should not read reduced traffic as inactivity or as an endpoint problem. The optional integer `retryAfterMs` is a hint for how long throttling should last before normal delivery resumes. Both fields are advisory.